Some members of Mateo's organization have turned on Chat and Cowork unified, which brings Cowork's features inside claude.ai chat. As the operations administrator, he wants to see how a particular plugin is being used in the Cowork sessions those members run.

The Claude platform's beta organization Analytics API has a dedicated object for this case. `BetaAnalyticsPluginChatCoworkUnifiedMetrics` reports a plugin's use in Cowork sessions recorded while members had Chat and Cowork unified turned on. The condition matters: the object covers sessions recorded while the setting was on, and it describes Cowork sessions even though its name also mentions chat. When Mateo groups plugin activity with `group_by[]=product`, the matching product value is `chat_cowork_unified`, one of three products on that endpoint alongside `cowork` and `claude_code`.